**`claude_project_document_deletion_failed`**

`ClaudeProjectDocumentDeletionFailed`, with type `claude_project_document_deletion_failed`, is an activity in Claude's Compliance API feed (`GET /v1/compliance/activities`). It records that a request to delete a document from a Claude project failed. The required `claude_project_id` names the project that the deletion targeted. Two further fields are optional and may be null: `claude_project_document_id`, the tagged (prefixed) ID of the targeted document, such as "claude_proj_doc_01HX...", and `filename`, which holds the document's name when it is known.